Pre-filling is a technique for shaping Claude's response through Anthropic's API. The developer places text in the `content` parameter of a message whose role is `"assistant"`, and that text pre-fills the response, which guides the output Claude produces. The technique is described in the evaluation log of the Claude Cookbook guide "Retrieval augmented generation", published July 2, 2024 and written for Claude 3-era models, so the description applies to models of that period.